**Q: After switching to Claude Platform on AWS, which of our nightly Admin API jobs survive? We have one listing API keys, one pulling rate-limit reports, and one reading `cost_report`.**

None of those three. Claude Platform on AWS supports four groups of Admin API (organization management) endpoints: workspaces, external keys for CMEK (customer-managed encryption keys), telemetry destinations, and usage and cost analytics.

API keys and rate-limit reports are unavailable, as are members, workspace members, invites, and both legacy reports, `GET /v1/organizations/usage_report/messages` and `GET /v1/organizations/cost_report`.

The cost job has a replacement in the beta endpoint `GET /v1/organizations/analytics/cost`, authorized on AWS by the IAM action `ListAccountCost`. Each request covers only the workspaces in its endpoint's region, and data starts at 2026-01-01.